**Bundling changes instead of sending them one by one**

After testing a new model on a copy of an agent, a developer typically holds several decisions: the model ID, an effort level, revised prompts, and possibly a different advisor model for the agent to consult. All of them belong in the same request. The ID and settings go into one object, such as `{"id": "claude-opus-5-6", "effort": "medium"}`, and the prompt and advisor changes travel beside it. That object is the `model` field of the agent update in Claude Managed Agents (beta).